**Why a direct connection fails inside the sandbox**

A command run by a sandboxed Claude Code or Agent SDK agent can fail when it tries to reach an outside host without going through the proxy. That is the intended behavior of sandbox-runtime, whose built-in proxy admits the configured domains. The confinement comes from a Seatbelt profile on macOS and from a separate network namespace on Linux. Being on the allowed list doesn't make a domain harmless: if the agent's credentials for it are permissive, the operator has to ensure the domain can't become a route for data exfiltration or for setting off further network requests.